A developer who is willing to record agent IDs by hand can provision Claude Managed Agents without repository files or `ant apply`, the command of Anthropic's `ant` CLI that syncs such files. The direct route passes a YAML definition on stdin to `ant beta:agents create <<'YAML'` and makes later edits with `ant beta:agents update --agent-id ... --version N`. One consequence matters when a project later moves to version-controlled files: `ant apply` cannot adopt an agent made this way, so a file describing that agent creates a second one.